The `unset ANTHROPIC_API_KEY` and `export ANTHROPIC_AUTH_TOKEN` steps of an `ant` CLI sign-in with the `org:admin` scope, used to manage a Claude Console organization, change environment variables only in the shell where they ran. Closing that shell undoes them. To keep working in it, remove the token variable and set `ANTHROPIC_API_KEY` again if you use it:

```bash
unset ANTHROPIC_AUTH_TOKEN
```